Three analysts at a logistics company share one agent, and each pastes a long preamble about company background, team preferences and reporting standards in front of every question. The preambles have drifted apart, so answers vary by who asks, and the repeated text uses tokens on every interaction.

With the Claude Agent SDK, that material belongs in `CLAUDE.md`, a file in the project directory that acts as the agent's persistent memory and instructions. The Claude Cookbook tutorial "The chief of staff agent" (September 12, 2025) gives two reasons. Defining project context, preferences and standards once makes the agent's behavior consistent, and dropping the redundant explanations reduces token usage. The analysts merge their preambles into one `CLAUDE.md`, set `cwd` in the Python SDK's `ClaudeAgentOptions` to its directory, add `setting_sources=["project"]`, and send only their questions from then on.